An infrastructure team runs an incident-triage agent and ships everything as Go binaries. Each investigation gets its own container, and they want to know what the binary inside should call.

Claude Managed Agents self-hosted sandboxes (beta) run tool calls in your own containers, and the Go SDK's environment worker is the piece that executes them. The per-session entrypoint has two steps. First, `signal.NotifyContext(ctx, os.Interrupt, syscall.SIGTERM)` produces a context that is cancelled on interrupt or SIGTERM. This is needed because the worker installs no signal handlers itself. Second, that context is passed to `HandleItem`, which services one already-claimed work item without polling:

```go
environments.NewEnvironmentWorker(client, environments.EnvironmentWorkerOptions{Workdir: "/workspace"}).HandleItem(ctx, environments.HandleItemOptions{})
```

`HandleItemOptions{}` can stay empty because the session, work and environment IDs come from forwarded `ANTHROPIC_*` variables, and the per-session secret comes from `ANTHROPIC_WORK_SECRET`. Cancelling the context still lets the worker upload changed memory-store files.